**Timeline: stages of AI adoption at Canva**

Anthropic's customer story about Canva gives one date, mid-2024. The other stages below are undated.

**Mid-2024: formalizing the tooling.** Canva started to formalize and expand its AI assistant tooling. Its founders drove a top-down philosophy meant to empower the workforce by making people familiar with the technology. Samantha Garrett, head of the internal AI Solutions team within Canva's IT Department, said, "We knew it was up to us to give our team the space and time to test, learn and discover what good prompting looks like."

**Early days of Claude for Work.** Canva felt that Claude was "built enterprise-first," in Garrett's words. The product was very young, but Canva was impressed by its roadmap and expected it to evolve in line with the company's needs.

**Spread across the company.** Canva, an Asia Pacific design and collaboration platform with more than 5,000 employees, gave its teams Claude for Work (the Enterprise plan). The story reports rapid demand and widespread adoption, from engineers to product managers.

**Sharing and teaching.** Employees posted AI success stories in internal Slack channels, including videos of what they had done with Claude. Canva University, the internal education team, put together "AI school" content. These efforts contributed to 65% of team members reporting that they use AI to increase productivity and effectiveness either "everyday" or "often."

**Looking ahead.** When the story was written, Canva was shifting from "AI everywhere" to "AI impact," in order to better quantify the productivity gains and business benefits of its AI investments.